Everyone at Aisha's youth employment charity can say why their coaching works, but the reasoning has never been written into a planning document. She wants Claude to build a program design toolkit and wonders what to hand over first.

The required context is the program's Theory of Change model, meaning the causal account of how its actions produce results. Documentation that covers inputs, outputs, immediate outcomes and goals serves as well. One suggested way to share it follows the form "If we do X → then Y happens → leading to Z impact". Aisha might write:

```
If we give each participant four one-on-one coaching sessions →
then they submit stronger job applications →
leading to steady employment and higher income.
```

She provides this statement, or her existing documents, to Claude together with the request for the Excel toolkit.